Nearly $10 trillion in assets is the figure one partner cited when Anthropic announced Claude for Financial Advisors, first published September 14, 2026. By the company's account, leading investment professionals manage that amount with the help of its data and intelligence foundation, which has governance, rigor and controls built natively into the platform. It said working with Anthropic puts its portfolio intelligence inside Claude. The company behind the number is Addepar.